A health-services researcher has tried extraction on ten notes and now faces a directory of several thousand. In clinical-note-extract, a skill in Anthropic's experimental Claude for Healthcare plugin, the workflow path tops out at a few dozen notes per call. Note text rides inline in the workflow's `args`, so the limit is how much text the orchestrator can emit. Larger corpora go through the runner script instead:

```
bun <skill-dir>/scripts/batch.ts <notes-dir> <schema.json> [out.jsonl]
NE_CONCURRENCY=12 NE_MODEL=sonnet bun .../batch.ts ./notes ./schema.json records.jsonl
```

The arguments are the notes directory, the schema file and an optional output file. The second line shows configuration through environment variables, setting `NE_CONCURRENCY` to 12 and `NE_MODEL` to `sonnet`, with records written to `records.jsonl`.